To keep food bank leaders up to date on regulatory, environmental, agricultural and economic trends, one nonprofit relies on a research environment that runs on a recurring basis. It was built on the Claude Developer Platform. Anthropic's customer case study identifies the nonprofit as Mid-Ohio Food Collective, which serves 20 counties in central and eastern Ohio through more than 500 partner agencies and programs.